**In my Zoom RTMS webhook I handle the event first and return 200 once the work is finished. That's the normal pattern, isn't it?**

For Zoom Realtime Media Streams (RTMS) that order is backwards. The RTMS quickstart in the partner-built Zoom plugin for Claude marks it as critical that the webhook handler respond with HTTP 200 immediately, before any processing. Its Express example therefore makes `res.status(200).send()` the first statement in the `/webhook` route, and only afterward reads the request body and passes the event to RTMSManager, the library from Zoom's official samples. Shortened to those steps, the route looks like this:

```javascript
app.post('/webhook', (req, res) => {
  res.status(200).send();  // FIRST!

  const { event, payload } = req.body;

  RTMSManager.handleEvent(event, payload);
});
```